**Testing slash commands alongside other parts of a plugin**

Some checks on a Claude Code slash command involve more than the command alone: whether it cooperates with the plugin's other components, whether it interacts properly with other commands, whether state carries over correctly from one invocation to the next, and whether a set of workflow commands runs in order. The plugin-dev plugin's command-development skill collects those four concerns in its testing-strategies reference as Level 7, which it calls Integration Testing.